A drone survey company built an admin form, backed by a Go service, for editing where Claude's stored secrets apply. The form omits the secret on save because nobody changed it. Some edits go through the form only to be rejected:

```text
auth: must include the secret in an update that lets the credential match more requests or changes another field of auth
```

The form updates Bundle credentials through the Claude Tag API, a beta available to Claude Enterprise organizations only. The rejection is `credential_auth_required`, status `400`. Two kinds of update need the secret: one that widens the set of requests the credential matches, and one that changes another field of `auth`.

The Go service has to send the update again with the secret in `Auth`, the name that the Go and C# SDKs give to `auth`. The form should ask for the secret whenever an edit is of either kind.